**Finding the report after an in-session security scan**

To read a finding's impact, exploit scenario, severity, confidence, and recommendation after a Claude Security plugin scan in a Claude Code session, open `CLAUDE-SECURITY-RESULTS.md`, where each finding has an ID like `F1`. To process those same findings with a program, use `CLAUDE-SECURITY-RESULTS.jsonl`, which stores one JSON object per line. Look for both files in the folder from which you launched Claude Code, inside the timestamped directory named `CLAUDE-SECURITY-<timestamp>/`.